An in-house counsel at a chemicals manufacturer fears an AI assistant that sounds sure of itself while overstating what it can prove. In patent work, a confident wrong answer is costly. He asks what a vendor saw in the model it chose.

Solve Intelligence uses Claude, and its Partnerships Lead, Angel Wang, named two qualities in Anthropic's case study. The first was performance: Claude "has consistently performed well across multiple tasks, particularly on long-context, reasoning-heavy requirements." The second addresses the counsel's worry directly. Wang said Solve Intelligence finds that Claude tends to be appropriately measured rather than overconfident or making promises it cannot substantiate, and that this matters for building trust in high-stakes patent work. Both points are Solve Intelligence's own assessment of Claude.